The number 9 means "audio plus transcript" when configuring Zoom's RTMSManager for Realtime Media Streams (RTMS). It results from joining two flags with a bitwise OR: 1 stands for AUDIO and 8 stands for TRANSCRIPT. In the RTMS quickstart of the Zoom plugin for Claude, the flags are written as named constants, and the result is passed to `RTMSManager.init` as the bitmask option `mediaTypes`:

```javascript
RTMSManager.MEDIA.AUDIO | RTMSManager.MEDIA.TRANSCRIPT  // 1 | 8 = 9
```